Every workspace that lacks 30-day retention, in each organization serving your customers, can gain zero data retention (ZDR) access to the covered Claude models through one action: accepting the end-customer ZDR terms in the Verification Portal. Read up on separating eligible traffic first. An entire linked Google Cloud project can likewise receive ZDR on acceptance if you use Claude Models on Google Cloud (Google managed). The workspace-wide effect applies to companies that have Legacy ZDR.